**Q: We've run rule-based detection for years. What does continuous behavioral monitoring of AI agents add?**

According to Anthropic's Zero Trust for AI Agents guide, it catches subtle compromises that evade rule-based detection. The guide gives two examples: gradual drift caused by memory poisoning, where an agent's stored context has been corrupted, and slow-acting supply chain attacks. To put the monitoring to work, the guide recommends defining acceptable variance thresholds for agent behavior and flagging deviations for review. Drift is measured over time against behavioral baselines, which are established during controlled deployment and draw on indicators such as tool usage patterns, output characteristics, and decision distributions.